**Three ways to list a predefined agent**

Adding an agent to a `predefined_agents` list in the beta Claude Managed Agents API can be done in three ways. To include the agent that owns the configuration, the entry is `self` (`BetaManagedAgentsMultiagentSelfParams`). An `agent` reference (`BetaManagedAgentsAgentParams`) allows an optional `version`, and a plain string gives an agent ID. The type that covers all three forms is `BetaManagedAgentsMultiagentPredefinedAgentParams`.